To save money on continuations, the developer of a real-estate listing writer lowers `max_tokens` on every follow-up call to `claude-sonnet-5`. A new helper function also rebuilds the request body in a different key order. Follow-ups now fail with a 400.

The product relies on Resumable Messages, a beta of the Claude API (header `resumption-2026-10-08`) that continues an unfinished turn with a resumption token. Its rules determine which request fields may differ when a turn resumes. A request that breaks them gets an `invalid_request_error` whose `error.details.error_code` is `resumption_request_changed`, and the API does not start the turn over.

That code means a field, a beta header, the user profile or a block differs from what the token allows, or that `max_tokens` is too low. Reordered keys can count as a difference, so both edits are suspects. Correct the request and send it with the same token.